Calling the Claude Managed Agents API and an agent using the network inside its runtime are two different kinds of traffic, and the Claude Platform IP address restriction touches only the first. Calls to the Agents, Sessions, Environments, Vaults, and Memory stores endpoints must come from an allowed address, whether they carry an API key or a Workload Identity Federation token. Runtime networking and the agents themselves fall outside IP allowlisting, the beta feature that enforces this.